A contractor building a virtual property-viewing app tidies her code by declaring all her variables at the top of the file. Afterwards the camera and microphone never start, and the object she uses to control them turns out to be empty.

In the Zoom Video SDK for Web, `client.getMediaStream()` works only after `client.join()` completes. Called earlier, it returns undefined, so there is no stream on which to start video or audio. The Zoom plugin's video-sdk/web skill marks this ordering as critical.

```javascript
// WRONG
const stream = client.getMediaStream();  // undefined!
await client.join(...);

// CORRECT
await client.join(...);
const stream = client.getMediaStream();  // Works
```

Her fix is to move the line below the awaited join, and then call `await stream.startVideo()` and `await stream.startAudio()`.